Local schema validation is how the Claude Java SDK treats a structured outputs schema that it derives from a class. Structured outputs have Claude return JSON following that schema. The Java SDK leaves the derived schema untransformed, and its validation rejects any constraint the API does not support. This differs from the TypeScript, C#, Go (struct schemas, in beta) and PHP helpers, each of which transforms the schema.

```java
// The schema derived from ContactInfo is validated, not transformed
MessageCreateParams.builder().outputConfig(ContactInfo.class);
```